Zoom webhooks deliver event notifications as an HTTP POST to an endpoint that the developer runs. In its comparison with WebSockets, the `zoom-general` skill of the partner-built Zoom plugin (`anthropics/knowledge-work-plugins`) lists their drawbacks as higher latency and the need for a public endpoint. Setup is simpler, though, and the skill rates webhooks as best for most use cases. The plugin's skill for this approach is `zoom-webhooks`.